**How the pre-meeting skill handles published research**

Claude for Financial Advisors, an Anthropic plugin for Claude Cowork, includes a pre-meeting skill that builds a client review prep document. One of its inputs is a research platform, meaning an asset manager's published research, with Capital Group as the example. Claude does not read that platform directly. A subagent named `claude-for-financial-advisors:research-read` does the reading, and the skill tells Claude how to treat what comes back.

Each research read returns Entries and Sources. The entries form the prep doc's research block, and they appear in the order the topics were searched. Their wording, citations and links stay exactly as the subagent wrote them: Claude is told not to summarize, merge, reword or add to them, and not to attach a "not a recommendation" line. The Sources lines go elsewhere, under the **Sources and as-of** line of the Data Note (the doc's provenance section), one per piece and as written. A read also carries `notes`, which are meant for Claude and are kept out of the doc.

A failed dispatch gets one more attempt. That applies when it errors, is refused at the concurrent-subagent limit, hasn't come back, or returns `CANNOT CALL`. If the tool names caused the failure, they are corrected for the second dispatch. When the second attempt also fails, the research block is left out and Claude explains why in chat. The skill normally has Claude finish a failed read inline, and research is the exception: Claude never reads the platform itself.

Research also has a limit on its role. It never stands in for a CRM fact, a portfolio figure, a plan value or a meeting note.